# How to Prepare a Workforce for AI Agents, According to Deloitte, BCG and Accenture

These steps assemble workforce guidance that three firms gave in Anthropic's 2026 State of AI Agents report. The firms did not present it as a sequence, and Boston Consulting Group (BCG) said its changes need to happen simultaneously.

1. **Plan for more than the technical rollout.** Deloitte forecast a 2026 pivot from exploring agentic AI to scaling it through redesigned workflows and business units, but said technical deployment is just half the challenge. The deeper risk is that behavior change is not sustained after workflows are transformed.
2. **Explain the benefit.** Deloitte said employees need clear communication about how working with agents improves outcomes and enhances their workplace experience.
3. **Reskill at every level.** BCG said workers at all levels will need to reskill to collaborate with agents. Deloitte added that upskilling goes beyond training people on new tools.
4. **Give people a reason to take part.** Deloitte advised incentivizing participation, because programs succeed only when employees adopt new processes without regressing to old behaviors.
5. **Update oversight.** BCG said quality controls and managerial systems need to evolve to handle non-human work product.
6. **Decide what authority to hand over.** Accenture argued that the return on investment (ROI) ceiling comes from willingness to redistribute authority, redesign workflows and trust intelligent systems with consequential decisions, not from the technology. It expected 2026 to separate enterprises that deployed agents from those that transformed around them.
7. **Run both tracks together.** Deloitte said agent deployment and human behavior change must proceed in tandem, with the workforce unified behind the transformation just as the IT estate is unified.